**Porting cached requests to another model or platform**

Before moving a Claude integration to a different model or platform, look at where its `cache_control` setting lives. If it sits at the top level of the request, it depends on a feature that some models and platforms do not provide, and those reject the field. The way forward on such a target is to remove the top-level field and rely solely on `cache_control` markers placed on content blocks. The feature to confirm support for is automatic prompt caching.